**Q: I'm impatient and would rather see graphics than a table of dates. Why does the social-content-engine skill stop at the calendar first?**

The gotchas file for social-content-engine, a skill in Anthropic's small-business plugin, calls the calendar checkpoint "the cheapest place to catch misalignment." Generating 10+ Canva designs takes API calls, time and user attention. If the calendar has the wrong dates or the wrong channels, or the owner changes their mind about a theme, all of that work is discarded.

The file gives an example of the cost. Designs are generated for all 12 posts before the schedule is agreed, and the owner then says, "Oh wait, I didn't want any posts the week of the 15th, I'm traveling."